A forced stop in self-hosted Claude Managed Agents (beta) is a request to `POST /v1/environments/{environment_id}/work/{work_id}/stop` that includes `force: true`. It changes the recorded state: the work item becomes `stopped` at once, with no wait for the worker to confirm the shutdown. It has no effect on how quickly a running tool call ends. The worker finds out about a stop on its next heartbeat whether the stop was forced or graceful, so an in-flight tool call finishes no sooner.